Tobias narrates short product answers for an online bike shop. His Python notebook produces a separate burst of audio for every sentence Claude writes, and he wants one clip that he can play from start to finish.

The sentence-by-sentence pattern in the Claude Cookbook's ElevenLabs voice assistant collects the audio in memory. Each sentence's streamed chunks are written to an `io.BytesIO()` buffer, the buffer's bytes are appended to a list, and the list is joined for playback:

```python
audio_chunks = []

# for each sentence; audio_gen comes from
# elevenlabs_client.text_to_speech.stream(...)
sentence_audio = io.BytesIO()
for chunk in audio_gen:
    sentence_audio.write(chunk)
audio_chunks.append(sentence_audio.getvalue())

# after all sentences
combined_pcm = b"".join(audio_chunks)
Audio(combined_pcm)
```

`Audio` is imported from `IPython.display`. Joining the bytes gives Tobias a single clip, but the sentences were still synthesized independently, so the speech can sound disconnected.